**How to get started with the Adspirer Marketing Analytics plugin**

Adspirer Marketing Analytics, Adspirer's read-only analytics plugin for Claude, includes slash commands that take a new user from connecting accounts to a first scorecard. The plugin's connector, Adspirer Analytics, connects to `mcp.adspirer.com`.

**Step 1. Connect your data.** Run the setup command:

```
/setup
```

It connects your ad platforms, Google Analytics 4 (GA4), Search Console and Tag Manager. During setup you choose what to report on, and you get a first read-only look.

**Step 2. Confirm what is connected.**

```
/status
```

The status command lists the connected ad accounts, GA4 properties, Search Console sites and Tag Manager containers. It also shows how much of your plan's usage is left.

**Step 3. Ask about the product if something is unclear.** Questions about supported platforms, pricing, plans, usage quota, connections or troubleshooting are handled by a skill called `adspirer-analytics-product-help`. This skill answers questions about Adspirer Marketing Analytics itself, and it draws its answers from current documentation.

**Step 4. Pull a scorecard.**

```
/performance-review
```

The result is a read-only cross-channel scorecard for the ad platforms you connected. It gives spend, conversions, CPA (cost per acquisition) and ROAS (return on ad spend), adds a blended total across the platforms, and shows the change against the previous period.